A Claude Code flag can reach a corporate launcher script as two arguments, `--flag value`, or as one, `--flag=value`, and a new version may switch forms, so the script must not rely on either spelling. Claude Code's arguments also have to arrive at `exec` untouched: same order, none consumed, none added. The only arguments the script strips are its own, which sit ahead of the Claude Code command. These rules apply to any launcher set with `CLAUDE_CODE_PROCESS_WRAPPER`, which works from v2.1.208 and is ignored on Windows.